**A replicas conflict while bringing sandboxes back**

Sandboxes in a restored self-hosted Claude Managed Agents deployment have to start, after your workers, in a way that picks up the temporary workspace retention of `0`. On Docker Compose that is `docker compose up --build -d` in the terminal used for the server, since `docker compose start` would retain the previous value. On Kubernetes, each sandbox chart release gets a `helm upgrade`, with no manual dispatcher scale-up beforehand and no `helm rollback`, as a rollback can push the value back up. Where the upgrade halts on a conflict concerning only `.spec.replicas`, repeat it with `--force-conflicts`.